# Troubleshooting: a 403 from the Claude API behind the self-hosted Agent Proxy

**Symptom.** A program running in a Claude Code session behind the self-hosted Agent Proxy, the HTTPS proxy that runners and sessions connect to, calls the Claude API with an API key and gets a 403.

**Likely cause.** The key belongs to a different Anthropic organization than the session does. Sessions run in your claude.ai organization, so even a key that you created yourself in the Claude Console counts as another organization's key.

**What doesn't fix it.** claude.ai has a setting that allows API keys from other organizations. It has no effect on sessions behind the proxy, so turning it on leaves the error in place.

**Fix.**

1. Find the ID of the organization that owns the key. For a Console organization, it is shown at platform.claude.com/settings/organization.
2. Add the full ID, a UUID, to the `SELF_HOSTED_AGENT_PROXY_EXTRA_ALLOWED_ORG_IDS` environment variable. Separate several IDs with commas.
3. Make the same change on every copy of the proxy.
4. Restart the proxy.

**Warning.** The list applies to all sessions behind the proxy, and each of them can send data to any organization on it. Add only organizations that you control.

**If the call still fails.** Listing an organization doesn't make every call work. Some calls made with a listed organization's key can still fail, and a program that depends on those calls should run outside the session.